Write down two values when rolling out a Claude Enterprise MCP tunnel upgrade on Kubernetes: the chart version and the digest of the new release. They are used for this upgrade and are needed again for later changes. On Docker Compose the concern is different. An operator who has one host and wants it to keep serving throughout should choose the procedure for applying the change with no gap.